**Mid-conversation system messages**

A mid-conversation system message delivers new instructions to Claude partway through a conversation while leaving the original system prompt alone. On Claude models with preserved thinking, it is the recommended way to change instructions. The alternative, rebuilding the system prompt, alters context that came before Claude's thinking blocks (the thinking content in its returned turns). Every thinking block after that change becomes invalid, and the Claude API can answer the request with a 400 error.